Ranking developers from highest spend to lowest on a Claude apps gateway works for one period at a time. Choose a single period, such as `daily`, and pass it as the only `period[]` value; a ranked request needs exactly one, even though `period[]` is otherwise repeatable. Then ask the admin API's `/v1/organizations/spend_limits/effective` endpoint for descending order by setting the `sort` parameter to `spend_desc`.

```
GET /v1/organizations/spend_limits/effective?sort=spend_desc&period[]=daily
```